Code that handles RBAC group members through the Admin API, or that inspects the reply after removing a member, may depend on a `group_id` field. Claude API version `2026-10-21` stops returning that field in both places. After upgrading, such code should read `rbac_group_id`.